# How to Check the Setup of a Zoom Meeting SDK App on iOS

These steps follow the first three checks of the Meeting SDK iOS preflight runbook, a file in the partner-built Zoom plugin for Claude.

**Verify the surface.** Make sure that the app embeds the Meeting SDK on iOS. An app that uses nothing but a REST `join_url` is not on the path that the runbook covers. If a wrapper platform is involved (Web, React Native or Electron), plan for extra runtime and bridge checks.

**Pick the UI.** Begin with the default/full UI. The runbook advises moving to a custom UI only once joining and starting meetings is stable.

**Gather the credentials.** The runbook lists three groups:

- the Meeting SDK app credentials, meaning the Client ID and Client Secret;
- a Meeting SDK signature/JWT, generated by the backend;
- the meeting identifiers, `meetingNumber` and the password, together with a ZAK, the credential used for host start flows, when one is needed.

**Put the calls in sequence.** The lifecycle has four steps, in this order:

1. Initialize the SDK and register the event handlers.
2. Authenticate the SDK session/token.
3. Join or start the meeting or webinar, using credentials appropriate to the role.
4. Handle in-meeting events and updates to network and media state.

In this sequence the handlers are registered at the first step, before authentication, and authentication is complete before the app tries to join or start.